The launch plan for a car-dealership listing writer has two phases. Dealers connect this month. Soon afterward, every billed request is meant to carry the dealer's own credential, and the team has filed the related setting under phase two.

The order is worth changing. The product uses Linked billing, a Claude Platform beta in which dealers pay for Claude usage through their own Claude organizations. Billing with customers' own access tokens calls for refresh tokens, which renew access without asking the customer. Those come from **Offline access**, the switch on the app's **Permissions** tab that lets the app request the `offline_access` scope. It should be on before any dealer links.

Turning it on later still works, at a cost: each linked dealer must approve again to give the app a refresh token. The team wouldn't unlink them first, and would ask for `billing:attribution offline_access`.